`scripts/run_demo.py` starts the ACME Travel example of anthropics/commerce-agents. With only the `travel` argument it brings up the API on port 8001 and the storefront on port 3001. The `--merchant` flag pairs the API with the portal on port 3101, and `--all` serves both web apps over one API.

```bash
python scripts/run_demo.py travel               # API :8001 + storefront :3001
python scripts/run_demo.py travel --merchant     # API :8001 + portal :3101
python scripts/run_demo.py travel --all          # both web apps over one API
```